`/v1/organizations/webhooks` is the set of Claude Admin API endpoints for organization webhooks, added in beta on October 20, 2026. They registered webhook endpoints for two event types. The first was for when Anthropic restricts or bans one of the organization's user profiles, which identify the end customers that API requests are for. The second was for when that restriction or ban ends. The beta header was `webhooks-2026-10-07`, and access had to be requested from the organization's Anthropic account team.